# How to Map a Vendor's AI Stack Before Reading Its Terms

In Anthropic's claude-for-legal repository, the `vendor-ai-review` skill (part of the `ai-governance-legal` plugin) has Claude map the layers of an AI deployment before it reviews any terms. The procedure runs as follows.

**Step 1: Ask about the stack.** Find out what the SaaS tool uses under the hood. Is it built on a cloud AI service? Does it reach a model provider directly or through a gateway? Does it rely on a hosted knowledge base?

**Step 2: Sort the answers into five layers.**

1. The end-user SaaS application that the organization signs up for, such as a CRM with AI scoring.
2. The API gateway or orchestration layer, such as Azure OpenAI Service, AWS Bedrock, Google Vertex or LangChain-hosted. It is often invisible but always has its own terms.
3. The model provider, such as Anthropic, OpenAI, Google or Meta.
4. The hosted knowledge base or RAG source, such as a vector database, third-party data corpus or retrieval service.
5. Additional subprocessors for analytics, logging or fine-tuning.

**Step 3: Review terms at each layer, not only the top one.** Every handoff is a flow-down risk. A no-training commitment at layer 1 is worth nothing if layer 3's terms differ and layer 1 never passed the commitment down.

**Step 4: Run the flow-down test on each flagged term.** The skill names training-on-data, data retention, subprocessor changes and liability as the main candidates. The test has four parts: search the contract for flow-down language, quote and verify it if it is there, produce a specific redline (a proposed contract edit) if it is not, and assign the gap a severity. A bare note to "check upstream terms" does not satisfy the skill.